A freelance translator on the Claude Pro plan sat down on Oct 29, 2026, opened the menu she used to pick which model answered her, and could not find the one she had been choosing for her draft work. She wondered whether something was wrong with her account.

The missing entry was Claude Haiku 4.5, and its absence was announced. Anthropic's Claude changelog entry dated Oct 29, 2026 said that Claude Haiku 5.5 replaced Haiku 4.5 in the model selector, the menu that lists the Claude models a user can choose. Haiku 4.5 left that menu the same day for users on the Free, Pro, and Max individual plans. Because Pro was among those plans, her menu reflected the change, and Haiku 5.5 was the Haiku model taking the older one's place.